**One baseline written before any document**

A differentiated lesson from Anthropic's k12-lesson-differentiation skill (repository anthropics/k12-teacher-skills on GitHub) consists of four documents, namely a teacher plan plus three tier documents. All four need a single starting point, whichever output path is used to make them. Claude is therefore instructed to write that starting point at Step 5a of the skill, ahead of creating any document, on every path. The file that serves as this common baseline is named `differentiation.json`.